**New admin here! I set up a status line script for Claude Desktop, and the log just says `was not run`. Is my script broken?**

The script never started, so look at the log entry before you look at the code. In Claude Desktop on third-party (3P), a `sessionStatusLine` entry in `main.log` containing `was not run` names its cause, and that cause is what you fix. Two examples are a folder that users can write to and a Windows path outside `Program Files`. On macOS and Linux, root must own the file and every parent folder, with no group or other write access, and the path can't be under `/home`, `/net`, or `/Volumes`. On Windows, the file belongs under `Program Files` or `Program Files (x86)` on the drive where Windows is installed. Restart Claude Desktop after the fix.